**"Rate limit exceeded" in Zoom Team Chat apps**

"Rate limit exceeded" is the error a Zoom Team Chat app meets when it goes over Zoom's request limits. The Team Chat troubleshooting guide in the partner-built Zoom plugin (anthropics/knowledge-work-plugins) gives two limits: 10 requests per second per user, and 100 requests per second per app. Its suggested solution is exponential backoff, meaning retries with a wait that doubles each time.